**When `values.create` is actually needed**

`client.beta.organization.apps.project_tag_keys.values.create` is required only when two things are true: the tag key, a category for labeling claude.ai projects, accepts just the values on its list, and your value is missing from it. Each request adds one value. Everyone in the Claude Enterprise organization can see tag key names and values, so leave sensitive information out. This Python SDK method is part of the beta Admin API.

```python
import anthropic

client = anthropic.Anthropic()

tag_value = client.beta.organization.apps.project_tag_keys.values.create(
    "tkey_011CApj74oBi3YEPAowfXi4W",
    value="CC-4410",
)
```